**Auditing a state bucket: are encryption keys or telemetry headers in there?**

*I inherited an Anthropic Terraform provider setup that manages our organization's resources. I assume the actual keys are sitting in state.*

They aren't. For organization resources, state holds no secrets. What it records for encryption keys is their identifiers, and for OpenTelemetry destinations it records the endpoint URLs and header names. It also holds the layout of your workspaces and service accounts, plus your federation issuers and rules.

All of that is stored in plain text. Even without secrets, the file shows which people and which service accounts can act in your organization, so include that in your audit when you review who has access to the bucket.